An agent step that must always run a particular tool needs a new approach once it moves from Claude Sonnet 5, Claude Opus 4.7, Claude Opus 4.8 or Claude Opus 5 to Claude Opus 5.6. The newer model doesn't let a Messages API request force the call. The replacement is to request the tool call in the prompt text, while the `tool_choice` type stays at `auto` (its default). The only other permitted type is `none`.